An infrastructure administrator rolls out one Claude Code settings file naming a model for Claude to consult. It does nothing for the group on Amazon Bedrock, and it works for only some of the people on Claude Platform on AWS.

```json
{
  "advisorModel": "opus"
}
```

The `advisorModel` key picks the model that answers the server-side advisor tool, and it depends on the provider. Where the advisor isn't available, as on Amazon Bedrock, the key has no effect, so editing the file won't help that group.

On Claude Platform on AWS, and on Claude Models on Google Cloud (Anthropic managed), the key requires Claude Code v2.1.300 or later. The administrator should check versions there and update older installs. The advisor is deprecated and turns off starting in January 2027.